Resource limits and network settings for session containers in Anthropic's claude-quickstarts self-hosted Docker demo go in `SANDBOX_DOCKER_RUN_ARGS`, which adds flags to `docker run`. Those flags apply to the attached, `--rm`, per-session container that `on-work.sh` launches for every work item claimed. The claims come from `ant beta:worker poll --on-work on-work.sh`, which takes its environment ID from `claude-lock.json` and its environment key from `.env`. The script that builds the image and then execs that poll command is `start.sh`.